The Zoom plugin's "Send Raw Data (Virtual Camera & Microphone)" guide blames choppy video sent through the Zoom Meeting SDK for Windows on wrong timing, and it says to match the FPS (frames per second) that the SDK suggests. The suggestion arrives in the `onPropertyChange` callback, where the `frame` field of `VideoSourceCapability` holds the frame rate:

```cpp
void onPropertyChange(IList<VideoSourceCapability>* caps, VideoSourceCapability suggest) override {
    target_width_ = suggest.width;
    target_height_ = suggest.height;
    target_fps_ = suggest.frame;
}
```